`{type: "any"}` and `{type: "tool", name: "..."}` are the two forced forms of `tool_choice`. Claude Fable 5 takes them along with `auto` and `none`. Sent to `claude-fable-5-2`, either one produces a 400 `invalid_request_error`, and the token counting endpoint rejects them too. The `none` value is unaffected, so a Claude Fable 5.2 turn that must not call tools can still use this setting:

```text
tool_choice: {"type": "none"}
```